**Comparison: what the cease-desist skill has Claude do, and what it leaves to people**

Receive mode of `/ip-legal:cease-desist`, a skill in the ip-legal plugin of Anthropic's claude-for-legal repository, triages a cease-and-desist letter that the user received. Its instructions divide the work between Claude, the user and counsel.

| Question | Claude's part under the skill | What stays with people |
|---|---|---|
| Merit of the claim | Give a triage rating, a structured read for routing | A formal merit opinion lives with counsel |
| Law cited by the sender | Flag it for the user | The skill does not autonomously call a claim valid or invalid |
| Opening a matter | Offer `/ip-legal:matter-workspace new <slug>` pre-populated, if none exists and the matter is material | The user decides whether to create it |
| Pre-empting or filing to cancel | Escalate without drafting | Outside counsel receives the escalation |

Two outcomes of the triage show how the division works in practice. If the confirmed path is to negotiate, Claude has a task to begin: the skill tells it to start a holding letter or negotiation track in the matter. If the confirmed path is to pre-empt, as with a declaratory judgment (DJ) action, or to file to cancel, the instruction is "do not draft." The escalation goes to outside counsel as specified in the IP litigation row of the practice profile, the file that the plugin's cold-start interview writes to record the user's enforcement posture and approval matrix.